# How to create a Message Batch with curl

The Message Batches API on Claude Platform processes many Messages API requests at once. These steps use the beta Create a Message Batch endpoint, `POST /v1/messages/batches`.

**1. Build the body.** The body holds a `requests` array. Every entry pairs a `custom_id`, a label you choose, with `params`, the Messages API parameters for that one request.

**2. Send the call.**

```bash
curl https://api.anthropic.com/v1/messages/batches \
    -H 'Content-Type: application/json' \
    -H 'anthropic-version: 2026-10-21' \
    -H "Authorization: Bearer $ANTHROPIC_API_KEY" \
    -d '{
          "requests": [
            {
              "custom_id": "my-custom-id-1",
              "params": {
                "max_tokens": 1024,
                "messages": [
                  {
                    "content": "Hello, world",
                    "role": "user"
                  }
                ],
                "model": "claude-opus-5-5"
              }
            }
          ]
        }'
```

**3. Read the reply.** The endpoint returns a `BetaMessageBatch` object, which describes the batch as a whole. It has ten fields:

- `type`, which is always `"message_batch"`
- `id`
- five timestamps: `archived_at`, `cancel_initiated_at`, `created_at`, `ended_at` and `expires_at`
- `processing_status`
- `request_counts`
- `results_url`

**4. Save the `id`.** This string uniquely identifies the batch. Store it whole and treat it as opaque, because the format and the length of these IDs may change over time.

**5. Check `processing_status`.** The field has exactly three possible values: `"in_progress"`, `"canceling"` and `"ended"`. A script that branches on the status needs a case for each of them. Processing begins immediately after creation, and a batch can take up to 24 hours to complete.